Before writing any code, a backend developer at a publishing house wants to sketch a database table for the services that her company has plugged into Claude, with one column per attribute.

The Claude API's List Connectors endpoint (`GET /v1/organizations/connectors`) supplies the shape. Each object in the response's `data` array describes one Connector, a remote MCP server added for members, with these fields: `id`, `created_at`, `created_by`, `directory_connector`, `enabled`, `installation_source`, `managed_auth`, `name`, `tool_policies`, `type` (always `connector`), `updated_at`, `updated_by` and `url`. The `id` has the prefix `mcpsrv_`. She allows nulls for `created_by`, `directory_connector`, `name`, `updated_by` and `url`, and plans a child table for `tool_policies`, which is an array.

The endpoint is in beta and requires `anthropic-beta: ce-connectors-2026-09-16`. Only Claude Enterprise organizations have it; Claude Platform (Claude Console) organizations and organizations with HIPAA readiness enabled do not.